**Q: I'm new to embedding Zoom on Android and keep losing track of what calls what. Is there a simple order I can memorize?**

The Zoom plugin, a partner-built Claude plugin in Anthropic's knowledge-work-plugins repository, gives a reference flow for a Zoom Meeting SDK Android app with four stages in this order:

```text
Android UI -> App Meeting Service -> Backend Signature API -> Zoom Meeting SDK
```

Its diagram also lists one item under each stage. User actions appear under the Android UI. A session state store appears under the App Meeting Service. Token/role policy is listed under the Backend Signature API, and meeting callbacks are listed under the Zoom Meeting SDK. Pairing each stage with its item is a handy way to remember both lists.